A developer estimating costs for a contract-drafting product built a budget around the prices of Claude Mythos 5.1, a model limited to organizations verified through Anthropic's verification programs. She is looking for a lower token price with matching headline limits.

Claude Fable 5.2 fits that search. Its base price is $8 per million input tokens and $40 per million output tokens, against $10 and $50 for Claude Mythos 5.1. Both models have a 1M-token context window, 128K maximum output on the synchronous Messages API and a reliable knowledge cutoff of June 2026. Both have always-on adaptive thinking, where the model decides how much to think, and both default to `high` for the effort parameter on the Claude API.

For 10 million input tokens and 1 million output tokens, Claude Fable 5.2 costs $120 and Claude Mythos 5.1 costs $150.